Two empty fields are holding up an administrator at an aquarium's membership desk. She has made a Keycloak user for an agent and needs to tie the account to that agent, which runs on a self-hosted Claude Managed Agents deployment that signs workload authorization grants.

On the user's **Identity provider links** tab, she links the deployment's provider. **Username** takes the agent ID. **User ID** takes the grant's `sub`, which she builds in three parts:

1. The deployment's issuer URL, with `wimse` in place of `https`.
2. The text `/issuers/default/agent/`.
3. The agent ID.

If the operator gives her a tenant ID for the agent, it goes in place of `default` in the second part. A later change to `sub` makes grants fail until the links are updated, so she asks the operator to tell her before an upgrade.